**`memories.retrieve`, `memories.update` and `memories.delete` (Anthropic TypeScript SDK, beta)**

Three methods on `client.beta.memoryStores.memories` work on a single memory in a memory store: `retrieve`, `update` and `delete`. They send GET, POST and DELETE respectively to /v1/memory_stores/{memory_store_id}/memories/{memory_id}. Their first argument is the `memoryID`, not the `memoryStoreID`. `retrieve` and `update` return a `BetaManagedAgentsMemory`, and `delete` returns a `BetaManagedAgentsDeletedMemory`. All three belong to the beta namespace of the Anthropic TypeScript SDK; `client` is the SDK client and `params` the request parameters.

```ts
client.beta.memoryStores.memories.retrieve(memoryID, { ...params }); // GET
client.beta.memoryStores.memories.update(memoryID, { ...params });   // POST
client.beta.memoryStores.memories.delete(memoryID, { ...params });   // DELETE
```